A creative director fears that a company-wide AI rollout would box in her art directors and copywriters, even though clients keep asking for more work in less time. TRY, Norway's largest communications group, faced a similar tension before it adopted Claude Enterprise. According to Anthropic's case study, TRY's clients increasingly demanded faster turnaround and more comprehensive deliverables. Meanwhile, time-intensive processes in proposal writing, research and routine tasks were consuming the time of TRY's creative talent. The group also had a condition for any fix: because of its entrepreneurial culture, TRY needed a solution that would enhance rather than constrain creative autonomy. The challenge, as the case study frames it, was delivering higher quality work more efficiently, and TRY went on to select Claude Enterprise after evaluating several AI solutions.